**One of my Claude Code sessions has incoming messages set to `refuse`. I assumed idle notices were a separate thing and would still get through. Right?**

That assumption is mistaken. A session's inbound controls, which decide whether cross-session messages are delivered, held or refused, treat an idle notice the same way as a message. With `refuse` on either side, no notice arrives. If the watched session refuses, it drops the request without recording or answering it, and the subscription expires unanswered after 12 hours. If the asking session is the one on `refuse`, it never subscribes in the first place. An idle notice is the single notice a session on the same machine sends when it next goes idle or exits, available with Claude Code v2.1.236 or later in both sessions.